**Decision guide: should this workload use a frontier orchestrator with cheap workers?**

The orchestrator pattern in Claude Managed Agents (beta) has a frontier model such as `claude-fable-5-1` plan and synthesize, while a cheaper model such as `claude-sonnet-5-5` does the token-heavy reading in parallel worker threads. The saving comes from moving reading to the lower rate. Three questions decide whether it applies.

**1. How much reading does the task involve?**
A broad, coverage-shaped task is the right fit: many items to check, each needing a lot of text read. Web research is one such task, and document review and log triage share the profile. A narrow question does not qualify, since it holds too little reading to shift to the cheaper rate.

**2. Does the raw material itself need frontier judgment?**
Fact-finding delegates well, because a worker can return a short finding. Subtle document analysis does not. The orchestrator sees only what the workers report, and a cheap reader may summarize away exactly the detail that mattered. For such a task the split is a poor choice.

**3. Will the orchestrator really delegate?**
If it answers from its own knowledge and starts no workers, you have paid for a frontier round-trip and gained nothing. In the output of the Claude Cookbook orchestrator-pattern notebook, such a run is recognizable because it has no `[spawn]` lines.

| Workload | Use the split? |
|---|---|
| Verifying twenty facts against web sources | Yes |
| Triaging a large volume of logs | Yes |
| Coverage-style document review | Yes |
| One narrow question | No, too little reading |
| Subtle analysis of a document's wording | No, findings may lose what matters |